**How many strict tools can one Claude Opus 5.6 request have?**

*We capped our agent at 20 strict tools per request because that's the Claude API maximum. Now we have about 60 tools we'd like to make strict, and we're moving to Claude Opus 5.6. Do we still need to split them up?*

No. Twenty is the figure for Claude Opus 5.5, not a ceiling for every model. On Claude Opus 5.6, a single request can include 256 strict tools, meaning tools defined for strict tool use, so your 60 fall well under that count.

The higher number is part of a broader change: Claude Opus 5.6 has higher schema complexity limits than Claude Opus 5.5. Any request that you still send to Claude Opus 5.5 remains subject to its limit of 20 strict tools.